A form may need the user to choose exactly one option while reading a friendly label, such as "Red" in place of `#FF0000`. In a Model Context Protocol (MCP) `elicitation/create` form under version 2026-07-28, such a field sets `type` to `"string"` and lists its options in a mandatory top-level `oneOf` array of `{ const: string; title: string }` objects. A `title`, a `description` and a string `default` can be added but are not required. This shape is named `TitledSingleSelectEnumSchema`.